**Precedence of `managedMcpServers` servers in Claude Code**

`managedMcpServers`, the managed setting that provides remote MCP servers to every Claude Code user (v2.1.259 or later), wins two kinds of overlap. When a server in local, project, or user scope has the same name as a provided server, the provided server takes precedence. When a plugin server or a claude.ai connector points at the same URL as a provided server, the provided server again takes precedence.